**Exercises with answers: reading how a Claude API turn ended**

**1. Name the response field that explains why generation stopped, and list its values.**
The field is `stop_reason`. It can be `end_turn`, `max_tokens`, `stop_sequence`, `tool_use`, `pause_turn`, `refusal` or `schema_enforcement_failed`.

**2. A product description ends in the middle of a sentence, and the field reads `max_tokens`. What are the fixes?**
The reply reached the request's `max_tokens` limit. Raise the limit or use streaming.

**3. How does `stop_sequence` differ from `end_turn`?**
With `stop_sequence`, the output hit a custom stop sequence. With `end_turn`, Claude completed its response naturally.

**4. An inventory agent receives `schema_enforcement_failed`, and the output looks nearly right. May it run the tool call anyway?**
It may not. This value means that the output never matched the supplied schema. The agent discards the output and runs no tools.

**5. A Python service calls `claude-fable-5-2` with the beta server-side `fallbacks` parameter, which re-runs a declined request on another model. Find the bug:**

```python
fallback_ran = any(
    entry.type == "fallback_message" for entry in response.usage.iterations or []
)
if fallback_ran:
    print(f"Served by {response.model}")
```

The usage check is correct, and it also covers sticky turns, which the fallback model serves without a `fallback` block in the content. The condition is incomplete, however, because the fallback model can itself refuse, and then nothing was served. The corrected test adds the stop reason:

```python
if fallback_ran and response.stop_reason != "refusal":
    print(f"Served by {response.model}")
```